Users of Mateo's editor plugin keep asking why the fast mode switch is greyed out. He has written his own rules to guess at availability, and the tooltip he shows is often wrong.

The TypeScript Agent SDK reports both the state and the cause. On Claude Code v2.1.219 or later, the `SDKControlInitializeResponse` returned by `initializationResult()` always includes `fast_mode_state`, which is `"off"`, `"cooldown"` or `"on"`. When something blocks fast mode, `fast_mode_disabled_reason` carries the reason code alongside it.

```typescript
// q is the Query returned by query()
const init = await q.initializationResult();
if (init.fast_mode_disabled_reason) {
  console.log(init.fast_mode_state, init.fast_mode_disabled_reason);
}
```

Mateo builds the tooltip from that code instead of re-deriving availability. Before v2.1.219, the response omitted `fast_mode_state` when fast mode wasn't available and never carried a reason.